**Q: My team lead says we should always use the most capable Claude model, no matter what we're building. Is that the right rule?**

That rule leaves out half of the decision. The evaluation in the Claude Cookbook guide on retrieval augmented generation, published July 2, 2024, during the Claude 3 era, gave a different principle: choose the Claude model that balances speed (latency) against output quality for your specific use case. The right choice therefore depends on what the application needs from each side of that trade-off. In that recorded run, a generated answer named Claude 3 Haiku as a specific example, and the judge model accepted it as consistent with the principle. That example reflects the models available in 2024.